**Listing, getting and deleting Retool workflows from Claude**

Three operations on Retool workflows have their own tool names for Claude: list, get and delete. To list workflows the name is `retool_list_workflows`, to get one it is `retool_get_workflow`, and to delete one it is `retool_delete_workflow`. This group of three forms the workflow portion of the 23 tools that the Retool plugin shows in the Claude marketplace.